To reach the native Zoom SDK (`videosdk.dll` or `sdk.dll`) from a WPF, WinForms or .NET application on Windows, C# code crosses two boundaries. It first passes a managed/unmanaged boundary into a C++/CLI wrapper named `zoom_sdk_dotnet_wrap.dll`, which then talks to the SDK over a native C++ interface. Application, wrapper and SDK make up the three-layer design that the Zoom plugin in Anthropic's knowledge-work-plugins repository lays out in its "SDK Wrappers and GUI Integration" guide.